**Why an Agent SDK agent might not see its CLAUDE.md**

When an agent built on the Claude Agent SDK shows no knowledge of the conventions written in the project's CLAUDE.md instruction file, check whether the file's level was enabled. The SDK reads CLAUDE.md only from levels named in its setting sources, and passing an empty array turns loading off. For a file stored with the project, the value to include is `"project"`. The option that carries this list is `settingSources` in the TypeScript SDK, as in `settingSources: ["project"]`, and `setting_sources` in the Python SDK, as in `setting_sources=["project"]`.